**Walkthrough: what the verify role does when "Test setup" runs on an EFS bucket**

Pressing "Test setup" in the Claude Console checks a customer-held Amazon S3 bucket for Enterprise Frontier Safeguards (EFS). If another company registered the bucket for the customer, that company presses the button. The role built for this test and for later checks is `anthropic-efs-${RoleDigest}-verify`, where RoleDigest is the CloudFormation stack's 20-character value.

**Assuming the role.** Anthropic must send an `sts:ExternalId` derived from the stack's parameters. A stack without a `UserProfileId` expects `anthropic-efs:${OrganizationId}`, and a stack deployed for one customer's user profile expects `anthropic-efs:${OrganizationId}:${UserProfileId}`.

**Declaring a purpose.** The call must carry the `sts:SourceIdentity` `anthropic-efs-verify`. Other roles demand their own values: `anthropic-efs-ingest`, `anthropic-efs-read`, `anthropic-efs-purge` for media erasure, and for maintenance any of `anthropic-efs-maint-manifest`, `anthropic-efs-maint-rewrite`, `anthropic-efs-maint-reclaim` and `anthropic-efs-maint-backstop`. The checks also try the roles, and some tries are meant to be refused.

**Probing.** The verify role reads the bucket configuration and handles test objects in two folders only:

```yaml
- Sid: ProbeUnderVerifyPrefix
  Effect: Allow
  Action: ["s3:PutObject", "s3:GetObject", "s3:GetObjectVersion", "s3:DeleteObject", "s3:DeleteObjectVersion"]
  Resource:
    - Fn::Sub: "${RetentionBucket.Arn}/verify/*"
    - Fn::Sub: "${RetentionBucket.Arn}/safeguards-data/verify/*"
```

**Inventory manifests.** The role may also read `manifest.json` and `manifest.checksum` under `inventory/` and `safeguards-data/inventory/`. Anthropic did not use that grant when the template was written. The S3 service (`s3.amazonaws.com`) writes inventory reports into those folders through the bucket policy statement `S3DeliversInventoryReports`, which allows `s3:PutObject` only if the request originates from this account and this bucket and sets `s3:x-amz-acl` to `bucket-owner-full-control`.